Looking up an organisation by name or by number, ordering an extract or a relational extract, and fetching an extract order are the actions reflected in five tool names from a Claude marketplace plugin. The lookups are `asic_mcp__lookup_organisation_name` and `asic_mcp__lookup_organisation_number`. The orders are `asic_mcp__order_organisation_extract` and `asic_mcp__order_organisation_relational_extract`, and the fetch tool is `asic_mcp__fetch_organisation_extract_order`. All five share the `asic_mcp__` prefix and belong to InfoTrack, the plugin for Australian legal, property and compliance searches.